**Viewing a session's folder in your editor or file manager**

To look at the files from a Claude Code session outside the Claude Desktop app, you can launch the folder directly in another program. The possible targets are editors installed on your computer and your file manager. In the Code tab, click the **⋯** that follows the session's title, or the one on its sidebar row, then pick the app you want under **Open in**.